# The memory-management skill in Anthropic's productivity plugin

Anthropic's GitHub repository anthropics/knowledge-work-plugins contains a productivity plugin, designed primarily for Cowork, Anthropic's agentic desktop application, and also usable in Claude Code. One of its parts is the memory-management skill, defined in `productivity/skills/memory-management/SKILL.md`. The skill describes a two-tier memory system for decoding workplace shorthand, acronyms, nicknames and internal language, so that Claude can understand a request the way a colleague would.

The frontmatter, the block of fields at the top of the SKILL.md file, includes these two lines:

```
name: memory-management
user-invocable: false
```

## The goal

The skill states its goal in four words: "Transform shorthand into understanding." It illustrates this with an invented request, "ask todd to do the PSR for oracle", which it calls meaningless without memory. With memory, the decoded form is "Ask Todd Martinez (Finance lead) to prepare the Pipeline Status Report for the Oracle Systems deal ($2.3M, closing Q2)". Three short tokens become a specific person, a named report and a specific deal.

## The two tiers

The first tier is working memory, a file named `CLAUDE.md` in the current working directory. The skill calls it a "hot cache", meaning the small set of common entries that is checked first. The second tier is deep memory, a subdirectory named `memory/`, which holds the full knowledge base. Frequently needed names and terms sit in the first tier, and the complete record sits in the second.